**How many user profiles per customer**

A user profile corresponds to one end customer of a platform built on Claude, so the platform creates exactly one profile for each. What counts as the customer decides the unit. If the customer is a company, the platform creates one profile for the company. If the customer is a person, the platform creates one profile for that person.